**When a rewritten shell command runs outside the sandbox**

A shell command in Claude Code can end up running outside the sandbox because a hook rewrote it into a command that is excluded from the sandbox. This behavior dates from November 19, 2026, when Claude Code 2.1.328 changed how such rewrites were handled. The hook type concerned is PermissionRequest.